**Getting the closing sentence of a Claude agent onto the screen**

An output such as "I've scheduled the planning session for 10am to 11am to avoid the conflict" is printed only after the agent, here on `claude-opus-5-6`, has no more tools to request. At that point the response's `stop_reason` is no longer `"tool_use"`, so the Python loop `while response.stop_reason == "tool_use":` finishes. The program picks the first text block out of the remaining response with `next(block for block in response.content if block.type == "text")`, stores it as `final_text`, and displays it through `print(final_text.text)`.